The `Cannot open agents` notice in Claude Code appears when you press `←` to background a session while an entry that can't move is queued. To clear it, get the entry out of the queue and press `←` again. For commands and `!` shell commands, wait for them to run at the end of the turn, or take them back with `Up` and clear the input box. `!` shell commands can't be taken back while anything else is queued, so in that case wait. For messages that can't move, such as one with an IDE selection attached, wait until Claude has read them.